An error from Sonnet 5.6 after moving to Claude Code 2.1.354 can come from a thinking value of `disabled` or `between_tools` set through `CLAUDE_CODE_EXTRA_BODY`. Removing the setting fixes it. A user who wants to keep `between_tools` can pin Sonnet 5.5 instead, since that version accepts the value. Anthropic's Claude Code changelog labels this a breaking change to `sonnet`.